# The Numbers in a PeakVI Run, Stage by Stage

The PeakVI reference (`atac_peakvi.md`) in the scvi-tools skill of Anthropic's Bio-Research plugin uses specific values at each stage of a single-cell ATAC-seq analysis. PeakVI is the scvi-tools model for such data. The values below appear in the order in which the stages run.

1. **Quality control.** A cell stays when it has more than 500 peaks and fewer than 50,000. The upper limit removes potential doublets. A peak stays when it is accessible in 10 cells or more, enforced by `sc.pp.filter_genes(adata, min_cells=10)`.

2. **Model creation.** The call `scvi.model.PEAKVI(adata, n_latent=20, n_layers_encoder=2, n_layers_decoder=2)` sets a 20-dimensional latent space with a two-layer encoder and a two-layer decoder.

3. **Training.** `model.train(max_epochs=200, early_stopping=True, batch_size=128)` caps the run at 200 epochs and enables early stopping. A plot of `model.history['elbo_train']` serves as the training check.

4. **Clustering and visualization.** The output of `model.get_latent_representation()` goes into `adata.obsm["X_PeakVI"]`. Neighbors are computed with `sc.pp.neighbors(adata, use_rep="X_PeakVI", n_neighbors=15)`, followed by `sc.tl.umap(adata)` and `sc.tl.leiden(adata, resolution=0.5)`.

5. **Significance filtering.** Among the results of `model.differential_accessibility`, which compares peak accessibility between two groups of cells, a peak is kept when `is_da_fdr_0.05` is true and the magnitude of `lfc_mean` is above 1:

```python
da_sig = da_results[
    (da_results['is_da_fdr_0.05']) &
    (abs(da_results['lfc_mean']) > 1)
]
```

Here `da_results` is the table that the differential accessibility call returns.